Nadia builds a booking tool for a recording studio with the MCP Python SDK. She has written an `if` check inside the function to catch start times such as 24 or -1, but Claude can't see that code and so doesn't know the allowed range.

The SDK lets an input carry a minimum, `ge`, and a maximum, `le`. Both go in the same Pydantic `Field` as the input's description, inside `Annotated`. With `from typing import Annotated` and `from pydantic import Field` imported, the input reads:

```python
hour: Annotated[
    int,
    Field(ge=0, le=23, description="Start hour on a 24-hour clock (2 p.m. is 14)."),
]
```

This has two effects. Claude sees the limits of 0 and 23 in the tool definition, which it reads when choosing values, and the SDK rejects any value outside those limits.